**Q: I don't get it. Why would one little opening line make Claude 2.1 so much better at finding things in long documents?**

Anthropic's explanation, given in December 2023, concerned the line "Here is the most relevant sentence in the context:" placed at the start of Claude 2.1's response. According to Anthropic, the line directs the model to look for relevant sentences first. That overrides Claude 2.1's reluctance to answer from a single sentence, especially one that appears out of place in a longer document. Anthropic stated a condition as well: it found that the prompt update produced very different outcomes in cases where Claude 2.1 was capable of giving an answer but was hesitant to do so.